# Worked example: an expense form, a refusal and a cut-off response

An agent built on the beta browser toolset in the Anthropic Python SDK files expense forms through a custom driver. Its tool runner, the helper that drives the loop, is given `stream=True` and `run_tools_eagerly=True`. Those options turn on early start: browser or computer calls can begin mid-stream, whereas by default a turn's calls wait until Claude's response ends.

**A refusal mid-stream.** Claude writes a call and keeps streaming. The SDK calls the URL policy, the file policy and the `confirm` approval callback before any call runs, with or without early start, so `confirm` fires while text is still arriving. It raises `ToolError("Submitting this form needs approval.")`. Claude gets that sentence verbatim. Text from any of the three checks is passed on as written, which is why it should contain no local paths.

**A dismissed dialog.** Later the site shows a native alert. The driver dismisses it and adds `anthropic.tools.browser.BetaDialogDismissed(kind=..., message=...)` to `state_changes` in its state report. Claude reads one line for each of the first three dismissed dialogs and a count for any beyond that. If the alert quotes a file location, the SDK leaves it in. The same holds for a member's error text, a failed download's error, and the line that an action such as `left_click` returns.

**A cut-off response.** In the final turn, `confirm` approves the click on Submit and the call starts. The response then reaches `max_tokens`. The form is submitted anyway, because a started call can't be taken back, and Claude never reads the result. Stopping the loop early at that moment would have had the same effect.